Amara, a backend developer, has a checking script that sometimes hangs on a slow network call, sometimes emits half-written JSON, and usually just prints a line like "checked". She wants to know which of these will stop Claude Code once broken checks are set to block.

The script is a command hook on `PreToolUse`, run before a tool call, and the setting is `"onFailure": "block"` (Claude Code v2.1.295 or later). Reaching the hook's `timeout`, which defaults to 600 seconds for command hooks, counts as a failure. JSON output that can't be parsed, or that fails schema validation, counts as well. Plain-text stdout from a command hook isn't a failure.

The hang and the malformed JSON therefore block the call, while "checked" with exit code 0 doesn't trigger `onFailure`. If she uses Code Mode, timeouts on `PreToolUse` work differently.